Each time Anthropic launches something new, the marketing staff at a retail chain ask their Claude administrator why they don't have it. His workaround is a calendar reminder to reopen their role and look for new switches. For the seasonal temps he wants the opposite: a fixed list that never grows.

The Capability access option on a custom role's Capabilities tab, available on the Claude Enterprise plan, handles both cases. Roles set to "All capabilities" or "All generally available" pick up new capabilities automatically as they launch. Roles set to "Only selected" include only the capabilities that the administrator selects.

He sets the marketing role to "All generally available," or to "All capabilities" if beta and research preview features are welcome too, and keeps the temps' role on "Only selected." A new feature still has to be enabled at the organization level before a role can grant it.